A student writing his first Win32 video app cares about two events: joining a call and someone's camera changing state. He asks whether handling just those two is enough.

According to the Zoom plugin's UI Integration Guide for Zoom Video SDK Windows, it is not. The app receives SDK callbacks through a delegate, a class deriving from `IZoomVideoSDKDelegate`, and that class must implement all 80+ callbacks. His two events are among them:

```cpp
class CustomZoomDelegate : public IZoomVideoSDKDelegate {
private:
    ZoomSDKManager* m_pManager;
    
public:
    void onSessionJoin() override {
        m_pManager->OnSessionStatusChanged(SessionStatus::InSession, "Joined");
    }
    
    void onUserVideoStatusChanged(IZoomVideoSDKVideoHelper* helper,
                                  IVideoSDKVector<IZoomVideoSDKUser*>* userList) override {
        // Handle video status changes
    }
    
    // ... implement all 80+ callbacks
};
```

Here `onSessionJoin()` reports the join to `ZoomSDKManager`, the app's class that holds the SDK pointers. `onUserVideoStatusChanged` receives the video helper and a list of users. The delegate is created and registered before the app joins the session.